Customer-owned storage for Enterprise Frontier Safeguards (EFS), in beta on Claude Platform on AWS, means that Anthropic writes workspace data to your bucket. If that bucket stops working, Anthropic is unable to write to it for the duration of the failure. Whatever Anthropic hasn't recovered is deleted about 1 day after the data was sent. Tell your Anthropic account team as soon as you notice that the bucket has failed.